Four to six key vocabulary terms, together with a note on whether the sourcing routine is established or scaffolded through an annotation frame, describe where Below-tier students start a differentiated social studies lesson. Above-tier students are grounded differently, by a forward standard taken from the state's vertical alignment and given as a code with a gist of 10 words or fewer. At-tier students get only a dash ("—"). All three entries fill the Entry point / grounding row of the Tier Design table in the teacher plan produced under Anthropic's `k12-lesson-differentiation` skill.